How many security sign-off edits in a row count as unusual? At a theater-lighting rental business with a Claude-based quoting tool, the developer wants an alert for rapid edits by one person, and the importer sometimes saves a record twice.

Claude Platform's sample Security posture burst rule reads stored Compliance API Activity Feed activities:

```sql
type == "org_security_control_attestation_updated"
AND actor.type == "user_actor"
| group by organization_uuid, actor.user_id over a sliding 1 hour of created_at
| where count(distinct id) >= 10
```

It keeps attestation changes made by people, groups them per organization and person, and fires at ten or more distinct activities in a sliding hour. The threshold of 10 and the 1-hour window are examples, so the developer chooses both from the business's own activity. Activities should be deduplicated by `id` before any rule counts them, which handles the double saves. The query is in no particular query language.